**Q: What can I do with an organization's external keys from the Anthropic Rust SDK? I especially need a way to validate one.**

Validation has a dedicated method: `client.organization().external_keys().validate(ExternalKeyValidateParams)` sends `POST /v1/organizations/external_keys/{external_key_id}/validate` and returns an `ExternalKeyValidateResponse`. The other five methods on `external_keys()` are these:

- `create(ExternalKeyCreateParams)` sends `POST /v1/organizations/external_keys` and returns `ExternalKey`.
- `retrieve(ExternalKeyRetrieveParams)` sends `GET /v1/organizations/external_keys/{external_key_id}` and returns `ExternalKey`.
- `update(ExternalKeyUpdateParams)` sends `POST` to that same ID path and returns `ExternalKey`.
- `list(ExternalKeyListParams)` sends `GET /v1/organizations/external_keys` and returns `Page<ExternalKey>`.
- `delete(ExternalKeyDeleteParams)` sends `DELETE` to the ID path and returns `ExternalKeyDeleteResponse`.